**Our PRs bounce back and forth for days over failing checks and reviewer notes. Can Claude in Slack take that loop off my plate?**

Yes. Claude Tag can watch a GitHub pull request and handle CI failures, review comments, and change requests as each one arrives, continuing until the pull request is ready to merge. Approving and merging remain your part of the work.

That split needs enforcing on the GitHub side. If you don't want Claude merging, turn on branch protection rules that restrict who can merge, because those rules bind Claude as well. Telling Claude in the Slack message that you do the merging is worth doing too, but it is only an instruction, and Claude can lose track of it.